**Reach of an Enterprise Admin API key over project tags**

An Enterprise Admin API key, which the primary owner of a Claude Enterprise organization creates in claude.ai, can read and set project tags on private projects as well as others. Its reach is therefore wider than a person's. Project tags are labels such as `cost_code` used to classify usage and cost, and their Admin API is in beta. Account for this reach before building on them.